On Friday afternoon, Sofia's pull request shows a failed check titled **A classifier had no result**. A teammate's change in another directory also got no risk rating, yet his check simply asked for the usual reviewers. She wonders why the outcomes differ.

The check belongs to Claude Approvals (public beta, Team and Enterprise plans). A classifier answers a question about a change, and when its run gives no answer, a condition normally reads `error` or `incomplete`. What follows depends on where the policy file uses the answer.

An override is a conditional part of a rule that can choose a verdict other than the rule's own. If an override needs the missing answer, the rule's own `verdict` stays in place, which is what her teammate saw. If the rule's own `if` needs the answer, the **Claude Approvals** check fails with that title, as it did for Sofia.